Sitting in a hotel lobby before a conference talk, Elena asks Claude Code to fix her demo and gets `API returned an empty or malformed response (HTTP 200)`. She joined the guest Wi-Fi a minute ago.

The `Response:` clause in the message shows which system answered. An HTML body, a missing Anthropic request id, or a named server such as `nginx` or `cloudflare` means something between Claude Code and the API replied in its place. Elena's clause says `body is an HTML page`, which fits a hotel sign-in page. On a network like that, she completes the sign-in in a browser and then retries.

At her office, where requests go through an LLM gateway, the remedy would differ: test the route with a direct request and fix the hop that returns the non-API response.